**Q: My MCP server can already read docs. How would I let Claude change a bit of text in one, without building anything fancy?**

A find-and-replace tool is enough. This one is written for version 1 of the MCP Python SDK, with `mcp` as the FastMCP server and `docs` as a dictionary of document IDs to content strings:

```python
@mcp.tool(
    name="edit_document",
    description="Edit a document by replacing a string in the documents content with a new string."
)
def edit_document(
    doc_id: str = Field(description="Id of the document that will be edited"),
    old_str: str = Field(description="The text to replace. Must match exactly, including whitespace."),
    new_str: str = Field(description="The new text to insert in place of the old text.")
):
    if doc_id not in docs:
        raise ValueError(f"Doc with id {doc_id} not found")

    docs[doc_id] = docs[doc_id].replace(old_str, new_str)
```

All three parameters are strings, and Python's built-in `replace()` does the edit. The `old_str` description tells the model that its text must match exactly, whitespace included.